**spiffe-helper drops a token file on our VM for the Anthropic SDK. How do I see its issuer and expiry without installing a JWT library?**

`jq` is enough. The file at `ANTHROPIC_IDENTITY_TOKEN_FILE` holds the JWT-SVID, the short-lived token that Idira Secure Workload Access issues and the SDK exchanges for Claude API access through Workload Identity Federation. On a VM, run this as your workload's user:

```bash
jq -rR 'split(".")[1] | gsub("-";"+") | gsub("_";"/") | @base64d | fromjson
 | {iss, sub, aud, lifetime: (.exp - .iat)}' "$ANTHROPIC_IDENTITY_TOKEN_FILE"
```

The filter takes the token's payload segment, converts the base64url characters to standard base64, decodes the result and prints `iss`, `sub`, `aud` and the lifetime in seconds. Keep the decoding local, since the token is a live credential that shouldn't go into a web-based decoder.